Claude Sonnet 4.6 has a context window of 1M tokens. Its maximum output is 128K tokens, a limit that applies to the synchronous Messages API of Claude Platform. On the input side the model accepts both text and images, and on the output side it produces text. Its Claude API model ID is `claude-sonnet-4-6`.